**Q: Order of operations for the employment-legal cold-start interview?**

In the `employment-legal` plugin (anthropics/claude-for-legal), the `cold-start-interview` skill opens the interview with Part 0, which covers your role and integrations. The footprint questions come next: states and countries, triggers for hiring and termination review, and severance practice. After the questions, the skill has Claude read the seed documents, which are the handbook and three termination memos. Claude then builds the jurisdiction-specific escalation table. The last step is writing the configuration file at `~/.claude/plugins/config/claude-for-legal/employment-legal/CLAUDE.md`.